**Academy Enrollments can leave the list without notice**

An Academy Enrollment is a record of one member's progress in one Claude Academy course, and the beta Claude API endpoint List Academy Enrollments (`GET /v1/organizations/academy/enrollments`) returns these records. Presence in the list is not permanent: an enrollment can drop out without notice. Two examples are a member leaving the organization and a member deleting their Claude Academy data. The endpoint is offered only to Claude Enterprise organizations, and not to those with HIPAA readiness enabled or to Claude Platform (Claude Console) organizations.